**Q: New to Claude Cowork. Do I need to paste my call transcripts into the chat one by one to get themes out of them?**

No pasting is needed. Drag the files into a single folder on your machine and point Cowork at it as the working folder. Include the transcript exports, plus any earlier themes brief and your theme taxonomy if you have one. A folder named `Calls / 2026-Q1` might hold `northwind-2026-01-14.txt`, `acme-2026-02-03.txt`, `globex-2026-03-11.txt` and `themes-taxonomy.docx`.

Cowork reads every transcript in place, covering the full quarter in one pass. It writes the themes brief back into that same folder, where it sits next to the transcripts it came from for traceability.